To project where spending on X Ads (Twitter Ads) will end up in the base case, multiply average daily spend by the remaining eligible days and add the spend to date. The inputs are actual spend and elapsed eligible days, and a further step sets required daily spend against recent delivery. Claude gets this method from `x-ads-budget-pacing`, one of the skills in the X Ads - Automations.app plugin on the Claude marketplace.